**`parsed_output`, `parsed` and `Schema` on message threads**

Each of these names is where one Claude SDK delivers parsed structured output on a message thread (beta, header `message-threads-2026-08-12`).

- `reply.parsed_output` (Ruby) is read after `output_config: {format: MyModel}` was passed to `thread(...)`.
- `parsed` (PHP) is set on the text blocks by `send()`, provided that `outputConfig` names a model class.
- `Params.OutputConfig.Format.Schema` (Go) points to the struct that `Send` unmarshals into.

In all three languages, the format is chosen when the helper is created, and later turns are bound to it.